Two teammates building a scholarship-finder agent disagree. One wants to switch on every extra ability Claude has for working in web pages, just in case. The other wants the leanest setup and asks what the extras cost.

The browser use toolset, `browser_toolset_20260801`, has four optional members. Enabling all four adds about 880 input tokens. The default members already add about 6,670 tokens on Claude Sonnet 5 and about 6,610 on the other supported models, so the full set comes to roughly 7,550 or 7,490. Moving the other way, disabling members with `configs` reduces the count.

They can settle the argument with measurements. The token counting endpoint estimates each candidate setup before anything is sent to the model, and the `usage` in a real response reports the exact count for that request.